**Servers first, sandboxes later on Kubernetes**

On Kubernetes, a restored self-hosted Claude Managed Agents deployment needs running servers and no new sandboxes while agents are paused again. The sandbox chart is left alone for now, since an upgrade of it would start sandboxes, and only the server chart gets a `helm upgrade`. Ready servers are no reason to ignore an error from that command; resolve it before moving on. Stopped servers that remain stopped after the ordinary upgrade are expected under autoscaling, which has its own two steps for starting autoscaled servers.